**The `contents` array and missing MCP resources**

An empty `contents` array is a forbidden reply for a non-existent resource in the Model Context Protocol (MCP), version 2026-07-28: servers MUST NOT return one in that case. The reason is ambiguity, since a client couldn't tell whether the resource exists and simply has no content or doesn't exist at all. Resources are URI-identified data that servers expose to clients. The required response for a missing one is a JSON-RPC error with code `-32602` (Invalid Params).